Noor manages a comedian's online presence, and her requests rarely fit one category. In a single afternoon she may want opportunities researched, channel performance examined, a media job handled and an account change made, and she doesn't always know which workflow applies.

Within the vidIQ plugin for Claude, `vidiq-mcp-specialist` covers that spread. According to the plugin's marketplace listing, it researches creator opportunities and channel performance with vidIQ MCP, which is the plugin's connection to vidIQ. It also routes requests to the right workflow, and it handles media jobs and authorized account changes.

The routing answers Noor's uncertainty about where a request belongs. One condition matters for her last task: the account changes that `vidiq-mcp-specialist` handles are authorized ones. Connecting vidIQ MCP in the first place is listed under a different component, `vidiq-get-started`.